**We want to pilot Inference hooks in shadow mode. I'm told that means tool calls and uploads won't be slowed down at all. True?**

No, both still wait. In Inference hooks for Claude Enterprise, your AI security server returns the verdicts, and its speed shows up in three places:

- Enforcement adds the server's round trip to every governed request in the organization.
- When **Validate tool calls** is on, a response that produces a tool call frame holds for its verdict, shadow mode included.
- When file checks are on, every checked upload holds for its verdict, again including shadow mode.

Make the verdict path fast, and load-test the server before you roll it out to a large organization.